**Code review: stream retry helper for the Claude Messages API (Python SDK)**

The change under review adds this function, which runs after any interrupted stream:

```python
def resume(client, question, partial):
    with client.messages.stream(
        model="claude-opus-5-6",
        max_tokens=1024,
        messages=[
            {"role": "user", "content": question},
            {"role": "assistant", "content": partial},
        ],
    ) as stream:
        return stream.get_final_message()
```

**Comment 1: wrong role for this model.** Seeding a new assistant message with the partial response is the method for Claude 4.5 and earlier. Models from Claude 4.6 onward, which includes `claude-opus-5-6`, take the partial response in a user message with a request to continue. Replace the second message:

```python
{
    "role": "user",
    "content": f"Your previous response was interrupted and ended with {partial}. Continue from where you left off.",
}
```

That wording follows Anthropic's sample continuation prompt, with `partial` filling the `[previous_response]` slot.

**Comment 2: the helper runs for every request.** Some callers use structured outputs and strict tools. Those streams are excluded from this kind of recovery. On interruption they should skip `resume`, drop the partial output, and resend the original request.

**Comment 3: what goes into `partial`.** Please confirm that it excludes half-finished `tool_use` or `thinking` content. Neither block type is recoverable in part; resumption picks up from the most recent `text` block.

**Comment 4: keep this.** Calling `stream.get_final_message()` lets the SDK assemble the complete `Message`. Using the SDK's built-in accumulation and error handling is the recommended practice for stream recovery.